**Why an early skill can disappear from a long Claude Code session**

A long session that has invoked many skills may no longer carry the ones used earliest once the conversation is compacted. The cause is a single token budget shared by every invoked skill: re-injection stops at that total, and the oldest skills are the first to go. This is how Claude Code handles invoked skills on compaction, according to Anthropic's "Steering Claude Code" article of June 18, 2026. Skills here are the instruction folders kept in `.claude/skills/`, each with a `SKILL.md` file.